The Claude Academy course "AI Fluency for Creative Work" sorts its five AI roles (No AI, Consultant, Tool Builder, Co-Creator and Medium) along a single dividing line. That line is a question about the finished piece: does AI-generated material appear in the final work the audience encounters? Every role, each of which is a common outcome of a Delegation decision, falls on one side of that line or the other.